**`otelHeadersHelper` and the Claude apps gateway telemetry relay**

`otelHeadersHelper` in a machine's managed settings conflicts with the telemetry relay of Claude apps gateway. In a Claude Desktop session on that machine, Claude Code sends the helper's `Authorization` header to the relay in place of the session token. The audit log then shows `auth.denied` with `reason: invalid_token` on `/v1/logs` or `/v1/metrics`. Remove the helper from those settings. With a Claude Code version before v2.1.307 bundled in Desktop, an `Authorization` header in `OTEL_EXPORTER_OTLP_HEADERS` or a per-signal form in those settings causes the same denial, so remove the variable.